Two sessions of a project-management agent update the same `roadmap.md` within seconds of each other, from separate sandboxes. One session's edit reported success and later vanished. The developer suspects a bug.

This is how conflicts resolve in Claude Managed Agents self-hosted sandboxes (beta). The file belongs to a memory store, held by Anthropic and synced periodically by the SDK's `EnvironmentWorker` (every 15 s at most, by default). When the agent changes a file that also changed remotely since the last sync, the store wins. At the next sync, the worker keeps the store's version, overwrites the local file, and logs a warning.

The agent's `write` or `edit` call still succeeds, and no error reaches it, so the worker's log is where the conflict shows. To recover, the agent can re-read the file and re-apply its change. Shortening the sync interval, down to 5 s, narrows the stale window.